**Revoke**, applied to a connect token on a Claude Enterprise MCP tunnel's page, stops that token from opening any new connection. It doesn't close existing ones at the same moment. Connections that the token already holds end within about 5 minutes. The limit stretches to 1 hour during an outage of Anthropic's token check. An Owner finds the action in the token's three-dot menu under **Connect tokens**.